While asking for help with a household budget, a teacher named Wren mentions her salary and then wonders whether Claude will carry that figure into later sessions.

She uses Claude Desktop on third-party (3P), where memory is a set of Markdown files that Claude writes and later rereads. In Claude Desktop 20.10192.0 or later, Claude is instructed to save what the user said, and not its own conclusions. It is also instructed to save private details, such as health conditions, pay, or ID numbers, only when the user asks it to remember them. To keep the figure, Wren should ask explicitly.

From Claude Desktop 20.12914.0, Claude is also instructed to update a private detail that a file already holds when the user says it has changed, such as after a raise. These are instructions to Claude, and Claude Desktop doesn't check the files against them.